**Inspecting the process behind Claude Code background sessions**

Background sessions in Claude Code are hosted by a supervisor process, which writes its log to `~/.claude/daemon.log`. To watch that file live, with each new line shown as it comes in until `Ctrl+C` ends the stream, run `claude daemon logs`. To learn which version the supervisor is, how many workers it has, where its socket directory is, and what state it's in, run `claude daemon status`.